The `aud` claim of a SPIRE JWT-SVID, the signed token a workload exchanges for Claude API access, should contain `https://api.anthropic.com`. Two more claims need checking in the decoded payload. `iss` should be the URL of the OIDC Discovery Provider that was registered as the federation issuer, and `sub` should be the workload's SPIFFE ID. Once those are confirmed, run the Workload Identity Federation exchange; when it succeeds, the returned `access_token` begins with `sk-ant-oat01-`.